**Someone told me Anthropic benchmarked voyage-code-2 as 17% better than other embedding models. Is that accurate?**

The number is right, but the claim was attributed to Voyage AI, the company behind the model. According to the recorded evaluation in the Claude Cookbook retrieval augmented generation guide (July 2, 2024), Voyage AI stated that its `voyage-code-2` embedding model offers 17% better performance than alternatives. The reference answer also said that the model "achieves state-of-the-art results on general-purpose corpora." When you cite the 17% figure, present it as Voyage AI's own statement as recorded in July 2024.